**Q: Is a "grant" in workload authorization grants a long-lived credential that I create and store somewhere, like an API key?**

No. In self-hosted Claude Managed Agents, a workload authorization grant is a short-lived JSON Web Token (JWT), and your self-hosted server is the party that signs it. The server takes that signed JWT to the authorization server guarding the MCP server and trades it for an OAuth access token. So two things are involved: the grant, which your server produces, and the access token, which it receives in exchange.

The identity inside the grant is the agent's. It does not identify a user. The feature is in beta.